A museum is building a tool that answers questions about old exhibition brochures. The developer earlier tested Claude on photographs of the pages, noted where image reading needed care, and now wonders whether bundling those pages into a PDF would sidestep such concerns.

It would not. PDF support on Claude Platform relies on Claude's vision capabilities, its ability to interpret images, and each page of a PDF is processed as an image. PDF requests are therefore subject to the same limitations and considerations as any other vision task.

PDF support still suits the brochures, since Claude can be asked about the text, pictures, charts and tables inside them when they are sent in a `document` content block through the Messages API. The developer should review Claude's vision limitations and plan for them in the PDF workflow just as in the photograph one.